A finance director has funded a project to replace her company's old order system. The new system has not shipped, and the engineers say they are still working out what the old one does. She asks whether this is unusual.

Anthropic, in describing its webinar "Modernizing Legacy Code with Claude Code," says it is common: "Most modernization programs stall before the new system ships." It gives three reasons. Legacy code, the old code being replaced, is poorly documented. The people who wrote it have moved on. And just understanding what the code does can cost more than rewriting it.

Anthropic's claim is that agents change this. The on-demand webinar covers what changes when agents do the work, and it includes live demos of Claude Code modernizing real codebases, which the director can watch with her engineers.